**Q: Claude produced half an answer and then refused. I have the `fallback_credit_token`. Can the fallback model continue from the partial text, even if it normally rejects prefill?**

Yes. The beta Claude API `fallback_credit_token` parameter, which carries a token from a refusal's `stop_details` into the retry, accepts an appended-assistant form. Send the original request body plus one extra `assistant` message. That message holds the partial text, with trailing whitespace stripped from its final text block, and the paired server-tool blocks streamed before the refusal.

Prefill means ending a request with a partial `assistant` turn. On a model that otherwise disallows it, the token authorizes that single prefill. This form isn't available when the request sets `output_format` or forces `tool_choice`. The token's other conditions still apply, including the 5-minute window.